A scheduled deployment in Claude Managed Agents (beta) with `async_tools` set to `{"type": "enabled"}` can fail on trigger after trigger while staying unpaused. This happens when the sessions its cron schedule tries to start are unable to use async tools, and each such run is logged as `session_creation_rejected_error`. For repeated failures, the remedy is a deployment update that disables `async_tools`; sending `null` gets a 400 error. With the Python SDK:

```python
client.beta.deployments.update(deployment.id, async_tools={"type": "disabled"})
```